**Our company's information is scattered across lots of places. Does Claude have anything for looking through all of it, or would I need to set up my own workaround?**

Claude has a feature built for this need, called Enterprise Search. It provides a dedicated project for searching across your organization's knowledge sources. In Claude, a project is a dedicated workspace, and the one that Enterprise Search provides has a specific job: finding information in what your organization knows.

It helps to tell it apart from Research, another Claude feature that extends Claude's reach. Research conducts systematic, multi-source investigations, while Enterprise Search is the feature aimed at searching an organization's own knowledge sources.